**Installing the Python Agent SDK without managing a virtual environment by hand**

Developers who would rather not create and activate a virtual environment themselves can let the package manager take care of it. For the Python Claude Agent SDK, that route is uv, a fast package manager that handles virtual environments automatically. After installing uv, two commands in this order produce a project with the SDK in it:

```bash
uv init
uv add claude-agent-sdk
```